**Checking that the Zoom plugin's connectors are working**

Confirming that the Zoom plugin's bundled MCP (Model Context Protocol) connectors came up with their tokens starts with looking at which tools the client shows. For the dedicated Zoom Docs server, the plugin's OAuth setup guide expects two: `create_file_with_content` and `get_file_content`. For the main Zoom MCP connector it expects four, covering meetings and recordings: `search_meetings`, `get_meeting_assets`, `get_recording_resource` and `recordings_list`.